Chart values and proxy settings are handled together for MCP tunnels in Claude Enterprise. An engineer who has deployed the tunnel components on Kubernetes with Helm, and who now needs to look up one of those values or settings, is dealing with a single subject. That subject is the configuration of the tunnel stack, the name for the deployed set of components such as `tunnel-client`, `setup` and `mcp-proxy`.